Source cards, diffs and an approval gate are possible in a chat UI because a Claude Managed Agents event log holds more than text. The cards come from `web_search` results, which arrive as a structured list of sources. The diff comes from the `old_string` and `new_string` of an `edit`. The gate corresponds to an `always_ask` tool call, where the session has halted until someone clicks, and ordinary replies stream in from `agent.message`. Anthropic's assistant-ui quickstart (`managed-agents/assistant-ui` in claude-quickstarts) implements this mapping.